The person preparing a ski resort's trip-planning assistant needs to see what Anthropic has approved for the organization, adjust the rules for new workspaces and switch an organization setting. Her hand-written IAM policy covers only bucket tasks.

For Enterprise Frontier Safeguards (EFS, in beta) setup on Claude Platform on AWS, a custom policy needs four `aws-external-anthropic` actions beyond the storage ones, each on `Resource: "*"`:

- `GetAccountPrograms` shows what Anthropic has approved for your organization.
- `GetAccountWorkspacePolicy` shows your organization's policy for new workspaces.
- `UpdateAccountWorkspacePolicy` changes that policy.
- `UpdateComplianceSettings` changes the Compliance API setting.

The Compliance API setting affects setup directly. Turning on EFS also turns on Access Transparency, which can't turn on while the Compliance API is off, and Anthropic then refuses the save. Allow all four actions even if the "IAM actions for Claude Platform on AWS" page doesn't list them.